**The unit of `amount` in Admin Cost API results**

`amount` is the cost field in each result returned by `cost_report`, the Cost API endpoint of Anthropic's Admin API. Its value is expressed in minor units of currency, not in whole dollars. The Claude Cookbook's Python example keeps the raw sum as `cost_minor_units` and divides by 100 to produce US dollars. Here `bucket_cost` is the sum of `amount` for one day and `date` is that day:

```python
daily_costs.append(
    {
        "date": date,
        "cost_minor_units": bucket_cost,
        "cost_usd": bucket_cost / 100,  # Convert to dollars
    }
)
```